Pagination in the Admin API's Claude Enterprise user-management endpoints comes in two styles, chosen by resource. Member and invite lists are ID-based: a request passes `before_id` or `after_id`, and each response supplies `first_id`, `last_id` and `has_more` to steer the next call. Group and custom-role lists rely on an opaque cursor. There, the response's `next_page` value goes back unchanged as the `page` parameter, and the list is finished once `next_page` is `null`.